Monday-morning recaps for a fantasy football app cover a dozen matchups, and the backend engineer would like several agents to write them up in parallel. He hesitates because he expects to open one connection per worker, route tasks, and merge outputs by hand.

A multiagent session in Claude Managed Agents (beta) leaves his client almost untouched. The coordinator, meaning the agent that delegates, is given delegation tools automatically and chooses for itself when to use them. No orchestration code is written. The application still creates one session and reads one stream. In the Python SDK, with `agent` created with a `multiagent` block and `env` being the app's existing environment, the session call is:

```python
session = client.beta.sessions.create(
    agent=agent.id, environment_id=env.id, async_tools={"type": "enabled"},
    budget={"type": "limit", "max_list_cost": {"amount": "2500", "currency": "USD"}},
)
```

The budget amount is in cents, so `"2500"` caps the session at $25.00.